`run.session_id or run.error.type` is a compact Python expression for the outcome of a deployment run, the record Claude Managed Agents (beta) keeps for each trigger attempt. It gives the session ID for a success and the error type for a failure, where `session_id` is null. Inside a loop over the Python SDK's list method, which sets the `managed-agents-2026-04-01` header automatically, it prints every run of one deployment:

```python
for run in client.beta.deployment_runs.list(deployment_id=deployment.id):
    print(run.created_at, run.session_id or run.error.type)
```